Dispatchers at a courier company complain that their booking screen is crowded, and each of them wants the fields arranged a little differently. Ahmed, who maintains the DevExpress WinForms application, plans to group related fields, move some onto tabs, limit how far boxes stretch, and let users rearrange things while the program runs.

For this work the Dx Winforms plugin, made by DevExpress and listed in the Claude marketplace, has the `devexpress-winforms-layout` skill. Its subject is DevExpress WinForms Layout Management, meaning form layout and docking controls. Among them is `LayoutControl`, which the skill covers with its three layout modes (free, flow and table), groups, tabbed groups, size constraints and runtime customization. Ahmed's four plans line up with the last four of those topics, and runtime customization is the one that concerns the dispatchers' own arrangements.